A clinical trials coordinator at a company on a seat-based Enterprise plan runs out of her included Claude usage while summarizing site reports. She does not know who manages seats and starts drafting an email to the IT help desk.

She can skip the email. When members of seat-based Enterprise plans hit their included usage limit, Claude shows a "Request usage credits" link. Clicking it sends a request to the organization's Admins asking for one of two things: a move to a Premium seat, if she currently holds a Standard seat, or usage credits enabled on her account so she can work past the limit. After the click, the link reads "Request sent to admin," confirming that her request for a higher seat tier or for credits has been submitted.